The daily check-in at an e-commerce team now runs 40 minutes, two engineers argue about database design while others wait, and the same obstacles come up day after day. The engineering manager wants to fix it.

For this meeting, called a stand-up or daily sync, the stakeholder-update skill in Anthropic's product-management plugin offers four facilitation tips. Keep it to 15 minutes, and take any discussions that emerge offline, which is where the database argument belongs. Focus on blockers, the things stopping people's work, because the skill considers them the highest-value part of a stand-up. Track those blockers and follow up on their resolution, which deals with the obstacles that keep returning. Cancel the stand-up if there is nothing to sync on, out of respect for people's time.